Jonas, a backend developer at an architecture firm, plans an audit script in two steps: ask for all the Claude projects, then fetch each one's labels. He also drafted a regular expression that splits project IDs into parts for validation.

Both ideas need adjusting for Get Project Tags in the Claude Admin API, which is in beta for eligible Claude Enterprise organizations. The endpoint, `GET /v1/organizations/apps/projects/{claude_project_id}/tags`, has a single path parameter, `claude_project_id`, a string holding the project's ID. The project tags endpoints don't list projects, so Jonas has to find each ID by another route and feed it to the script. The ID should be treated as an opaque string, meaning a value that is passed along unchanged, so his script should store and send it as is and drop the parsing step.